After moving a tab to a page, a driver for Claude's beta browser toolset reports back the page's `url`, `status`, and `title`. Those fields make up `BetaBrowserNavigateResult`. Where to go and which tab to use come in as `url` and `tab_id` on `BetaBrowserNavigateInput`. Both the Python and TypeScript SDKs put this exchange in the driver's `navigate` method, shown here in TypeScript with `backend` as your automation wrapper.

```typescript
protected override async navigate(
  ctx: BetaToolsetCallContext,
  input: BetaBrowserNavigateInput
): Promise<BetaBrowserNavigateResult> {
  const page = await this.backend.goto(input.url, input.tab_id);
  return { url: page.url, status: page.status, title: page.title };
}
```